**Q: Can my own systems kick off Claude Code over HTTP?**

Yes, through an API routine. A routine is a Claude Code automation configured once with a prompt, a repo and connectors, and an API routine is one triggered by API calls. Every routine gets its own endpoint and auth token. You POST a message and get back a session URL. That lets you wire Claude Code into alerting, deploy hooks, internal tools or anywhere else you can make an HTTP request. Anthropic's example prompt from the April 14, 2026 research preview launch was:

```
Read the alert payload, find the owning service, and post a triage summary to #oncall with a proposed first step.
```